Monday's test run of a podcast show-notes generator looked good: the long style guide at the start of each Claude request was being reused. On Tuesday the developer pointed the same code at another Claude model as part of a cost comparison and assumed Monday's result still applied.

It doesn't carry over, because Claude's prompt cache is per-model. Evidence that caching worked on one model is not evidence about the next one. In a cost-reduction search, the caching health check is re-run after every model decision, and after every effort decision too. For the new model, the developer confirms that cache breakpoints are set, that the cached prefix holds no dynamic content, and that `cache_read_input_tokens` is nonzero in responses. Only then are Tuesday's cost figures fit to compare with Monday's.